Expiry, not the moment you edit a list, may be what ends a past tester's tokens. Picture a contractor who helped test your OAuth app and has now left the project. Tokens that the app obtained for them earlier might stay usable until they expire, even though you've deleted their email address. This caveat applies to removals from the **Test users** list of a Sign in with Claude app (beta) in the Claude Console.